**Reviewing a teammate's Agent Skill: `SKILL.md` points to an index page, and that page points to the real docs. It looks tidy. Should I approve it?**

Ask for a flatter layout. References in an Agent Skill should be one level deep, meaning that each reference file is linked directly from `SKILL.md`, which ensures Claude reads complete files when needed. Your teammate's structure has the shape `SKILL.md` → `advanced.md` → `details.md`, which is too deep: Claude might only preview a file that it reaches through another referenced file.

Moving the index into `SKILL.md` fixes it:

```markdown
# SKILL.md

**Basic usage**: [instructions in SKILL.md]
**Advanced features**: See [advanced.md](advanced.md)
**API reference**: See [reference.md](reference.md)
**Examples**: See [examples.md](examples.md)
```

All three files are now a single hop from the main instructions.